Tomás, a trainer who prepares workshop decks on a Windows laptop, opened the Claude panel in PowerPoint one morning and found his earlier conversations gone. The skills he had uploaded were missing too. He assumed he had deleted something by accident.

His symptoms matched a known issue with Claude for PowerPoint, the add-in for Pro, Max, Team, and Enterprise plans. After the September and October 2026 Microsoft 365 updates on Windows, some users were missing their chat history and uploaded skills in the Claude add-in. Anthropic said it was working with Microsoft to solve the problem and pointed to interim steps that users and their IT teams could take. The report concerned Windows and only some users, so Tomás's useful first check was whether his machine had received those Microsoft 365 updates.